**Which identity should my server use to bill a linked customer on the Claude API? I was going to use my personal account.**

A personal account won't do it. With Linked billing (beta, part of Claude Platform OAuth), your back end sends a customer's Claude API requests as your app's operator service account. This is a non-human account that lives in your own Claude organization, and it's the only account able to bill linked customers.

So after a customer such as Acme links its organization to your app, Acme's requests go out from your back end as that operator service account, and you mark the ones that Acme should pay for. A customer's own OAuth access token also counts as that account, but only for billing that customer.